Two switches could stop Claude from calling the vetting server at a drone-surveying startup, and the developer isn't sure which one to ask the Owner to flip. She still wants to read the setup while she rewrites the server's rules.

The feature is Inference hooks, available only to Claude Enterprise organizations. It holds prompts and tool calls until the organization's AI security server allows or denies them. It has two levels of off. **Enforce verdicts** off, on the Inference hooks settings page, pauses checks and leaves that page usable, which is what she needs. **Allow for your organization** off, in **Data and privacy** settings, stops all checks and also makes the Inference hooks settings unavailable until it is turned back on.

Neither choice loses her work, because the endpoint configuration, custom headers, and signing secret are kept either way. Configuring the feature requires the Owner or Primary owner role.